Elena runs developer tooling at a small agency. She wants her catalog of standard Claude Code plugins to feel like part of the furniture, so she considers calling it `builtin` or `synced`.

Claude Code doesn't let a plugin marketplace, the catalog defined by `marketplace.json`, take either name. It already uses four names for plugins that don't come from a marketplace:

* `inline` for plugins loaded with `--plugin-dir`
* `builtin` for built-in plugins
* `skills-dir` for plugins auto-loaded from `.claude/skills/`
* `synced` for plugins synced from your claude.ai account

The name `claude-plugin-test` is reserved too, so Elena can't use it for a throwaway trial catalog. She sets `name` to `agency-standard` for the real marketplace and `agency-trial` for her experiments.